**Matching API paths to retention terms**

*Going through our gateway logs and tagging each Claude URL path. Which path do the batch data-handling rules attach to?*

Tag `/v1/messages/batches`. That is the endpoint of the Message Batches API, Claude Platform's way to process many Messages requests asynchronously, and it is the one to which the batch processing terms apply.

Three terms belong with the tag. Traffic to this endpoint is not eligible for zero data retention (ZDR). It is not HIPAA eligible either. Request and response data is kept for up to 29 days after the batch is created. In your logs you may also see the related call `DELETE /v1/messages/batches/{batch_id}`, which removes a batch after it has been processed.